The `workflows` setting in Claude Managed Agents (beta) gives an agent the ability to start a dynamic workflow run, a mechanism suited to work with many pieces, such as hundreds of documents. It does not tell the agent when a run is called for. That guidance comes from a line in the agent's `system` prompt, and dynamic workflows should not be turned on without one. Because the `multiagent_20261001` type enables `workflows` by default, agents of that type need the line unless workflows are disabled.